To shave startup time, a restaurant-reservations bot starts its agent session first and looks up the restaurant's booking-system key afterwards. The follow-up request that tries to hand over the key is rejected every time.

The order of operations is the cause. In Claude Managed Agents, credentials live in vaults, the platform's credential store, and a session receives them through its `vault_ids` field. That field can be set when the session is created, but not through session update. The SDK docstring for the update field reads: "Not yet supported; requests setting this field are rejected".

The fix is to resolve credentials first. The backend finds or creates the restaurant's vault, stores the key in it, and then passes the vault's ID in `vault_ids` on the session create request. If a running session turns out to need a vault it lacks, the app creates a new session with that vault listed.